Enterprises that want round-the-clock, hyper-personalized customer service need agents that handle both simple inquiries and the complex processes once left to human staff. Anthropic's customer case study describes one company that builds such AI agents with Claude and connects them to a business's existing ticketing systems and customer databases, so that white-glove support can be offered at scale. That company is Decagon, a software platform for customer support.